**What worktree isolation does to changes in Claude Code**

Worktree isolation in Claude Code keeps changes on a separate branch in a separate directory. Because of that separation, agents running in parallel each edit their own copy of the files. The separate directory is a git worktree under `.claude/worktrees/`, and the mode starts from the `-w` flag or from `isolation: worktree` in subagent config.